**Q: There seem to be two Claude offerings on Google Cloud. Does only the Anthropic managed one get fast mode for Claude Fable 5.2?**

Both have it. Claude Models on Google Cloud (Anthropic managed) and Claude Models on Google Cloud (Google managed) each support fast mode for Claude Fable 5.2, and each enables it with `speed: "fast"`, the setting you'd use on the Claude API.

Pricing is the thing to check. On the Google managed offering, Google Cloud sets the prices, so don't carry fast mode rates over from another platform when you estimate costs there.